The pod behind a cinema's showtime-blurb generator has a Kubernetes token on disk, yet the Anthropic side was set up to trust the company's Microsoft Entra tenant. On Azure Kubernetes Service (AKS) with Entra Workload Identity, the pod first swaps that projected token for an Entra one, which the Claude API's Workload Identity Federation then exchanges. In Python:

```python
import os
from pathlib import Path
import requests

response = requests.post(
    f"https://login.microsoftonline.com/{os.environ['AZURE_TENANT_ID']}/oauth2/v2.0/token",
    data={
        "grant_type": "client_credentials",
        "client_id": os.environ["AZURE_CLIENT_ID"],
        "scope": "api://<APP_ID>/.default",
        "client_assertion_type": "urn:ietf:params:oauth:client-assertion-type:jwt-bearer",
        "client_assertion": Path(os.environ["AZURE_FEDERATED_TOKEN_FILE"]).read_text(),
    },
    timeout=5,
)
response.raise_for_status()
entra_token = response.json()["access_token"]
```

The request is a form POST. `client_assertion` carries the projected file's contents, `client_id` is the managed identity's client ID, and `<APP_ID>` is the client ID of the app registration representing the Claude API audience. The Entra token arrives in the response's `access_token` field.